Approval of an earlier release does not carry over when an author revises an Agent Skill. The revised files might now include a script, a network call or an instruction that reviewers never saw, so enterprises treat every update as a new deployment that needs full security review. The team should also run the complete evaluation suite on the revision first. These two checks come before promoting a new Skill version to production.